`MyMic`, the headless virtual mic example in the Zoom plugin's guide to the Zoom Video SDK for Linux, implements four callbacks of `IZoomVideoSDKVirtualAudioMic`. `onMicInitialize` stores the audio sender, `onMicStartSend` sends PCM audio, `onMicStopSend` handles stopping and has an empty body in the example, and `onMicUninitialized` resets the sender pointer to `nullptr`.

```cpp
class MyMic : public IZoomVideoSDKVirtualAudioMic {
    IZoomVideoSDKAudioSender* sender_;

    void onMicInitialize(IZoomVideoSDKAudioSender* sender) override {
        sender_ = sender;
    }

    void onMicStartSend() override {
        // Send PCM audio
    }

    void onMicStopSend() override {}
    void onMicUninitialized() override { sender_ = nullptr; }
};
```